**I've kept books for years and assumed QuickBooks summary totals were the safest numbers to quote. Does month-end-prep just use those?**

It doesn't, because the month-end-prep skill in Anthropic's small-business plugin considers them unreliable. Its warning is blunt: "QuickBooks summary fields lie." The skill names two traps. The AP (accounts payable) aging summary nets vendor credits into its buckets and can show a negative overdue figure. The P&L summary can report expenses as zero even though real expense rows exist. Before quoting any total from a QuickBooks summary object, Claude is told to read `shared/quickbooks-report-traps.md`, which the skill references as `../../shared/quickbooks-report-traps.md`. To get a dependable figure, it totals the rows or uses the detail call instead of the summary field.